**"Web researcher" is an ordinary agent**

"Web researcher", the worker of a Claude Managed Agents (beta) research team, has no `multiagent` block. It is defined by `name`, `description`, `model`, `system` and `tools` alone. Only the `claude-opus-5-6` lead carries `multiagent`, and because its roster needs the worker's ID, the worker is created first. In the Python SDK:

```python
worker = client.beta.agents.create(
    name="Web researcher",
    description="Fast, low-cost, read-only researcher. Give it one well-scoped question; it searches, reads, and reports findings with sources.",
    model="claude-haiku-5-5",
    system="Answer exactly the question you are given. Search and read as much as you need, then report concise findings with a source URL or file path for every claim.",
    tools=[{
        "type": "agent_toolset_20260401",
        "default_config": {"enabled": False, "permission_policy": {"type": "auto"}},
        "configs": [{"name": n, "enabled": True} for n in ("read", "glob", "grep", "web_fetch", "web_search")],
    }],
)
```